Fable was handed what Ramp CTO Rahul Sengottuvelu called "deep critical problems" in Ramp's large monolithic Python codebase. He gave it two instructions: fix all the import cycles, meaning modules that import one another in a circle, and make the app lazy, since an enormous number of Python modules are involved when it boots. Speaking on Office Hours with Boris Cherny, Sengottuvelu said Fable made a lot of progress on both and that a lot of the resulting code was merged.